When a law school clinic takes on a new client, it can run a structured intake with cross-area issue spotting and conflict flags through `/legal-clinic:client-intake`, the Clinic Intake agent. For a case analysis memo laid out in IRAC form (issue, rule, analysis, conclusion) with the gaps in research marked, the clinic uses `/legal-clinic:memo`, known as Case Memo Scaffold. These two agents ship in `legal-clinic`, a plugin in Anthropic's Claude for Legal repository, and an attorney reviews what they draft.